**Q: I tried to switch off human review for one of our Workspaces through the Claude platform's beta Workspaces API and got a 400 complaining about transcripts storage. What does it want from me?**

That response carries `error_code: "transcripts_storage_required"`. The API returns it with HTTP 400 when a request would leave the Workspace with `inference_data_privacy.human_review` disabled and `inference_data_privacy.transcripts_storage` not set to External Storage.

The two settings are linked because, with human review disabled, your organization reviews its own flagged requests. For that Workspace, it can receive those requests only in External Storage, so `transcripts_storage` has to be set to it. The error's `details` object is `BetaTranscriptsStorageRequiredErrorDetails`, which repeats the `error_code`.